Getting Claude API features soon after launch while staying on an AWS account depends on the offering chosen. With `bedrock-runtime` or `bedrock-mantle`, availability is set by Amazon Bedrock's own release schedule. The alternative typically matches the Claude API's release day, subject to some feature limitations, and covers code execution, Agent Skills, beta features and the Messages API. Developers who want that full Anthropic platform with AWS access should look at Claude Platform on AWS.